**Two of our agents react differently to the same style of `multiagent` update. One keeps its old settings and the other gets overwritten. Bug?**

Probably not; compare the types. In Claude Managed Agents (beta), `multiagent` is the block that lets an agent hand work to other agents, and its update behavior depends on the type on both sides. If the stored block is `multiagent_20261001` and the update is also `multiagent_20261001`, the update is merged into what's stored. If either the stored block or the update uses the `coordinator` type, the update replaces the block as a whole.

So the agent that kept its settings likely had `multiagent_20261001` on both sides, while the overwritten one had `coordinator` on at least one. For that second case, send every setting you want to have, because omitted ones take their defaults.